**Q: My understanding is that when rfq-to-quote starts from a similar part's model, the tolerances still come only from the new customer drawing. Is that correct?**

That is correct. On Path B of the rfq-to-quote skill in Claude for Manufacturing, where a different part's model is adapted for the estimate, every feature and tolerance on the estimate is read from the customer's drawing and cites its view and zone. Nothing is carried over from the prior part's drawing.

The remaining work is done exactly as in the C2 build, the normal path where the model is built from the drawing: stock, datums, setups and operations, questions for the estimator, and cost-down ideas.